# Lab exercise: inspect one connector and its role permissions with Bash and cURL

In this lab you answer two questions about a connector in a Claude Enterprise organization: how is it configured, and what may each custom role do with it? Both answers come from the Admin API's Connectors API.

**You need** a Compliance Access Key with `read:compliance_org_data`, the Compliance API turned on, and an organization without HIPAA readiness enabled, because this beta API isn't offered to organizations that have it.

**Step 1.** Define a wrapper so that the beta header is never forgotten.

```bash
get() {
  curl --fail-with-body -sS \
    "https://api.anthropic.com/v1/organizations/$1" \
    -H "x-api-key: $ANTHROPIC_COMPLIANCE_ACCESS_KEY" \
    -H "anthropic-version: 2026-10-21" \
    -H "anthropic-beta: ce-connectors-2026-09-16"
}
```

**Step 2.** List the connectors and copy the `id` of the one to inspect into `CONNECTOR_ID`. Connectors added by Anthropic are listed alongside the others.

```bash
get connectors
```

**Step 3.** Retrieve that connector. Note whether it's on, which tools it restricts and who added it.

```bash
get "connectors/$CONNECTOR_ID"
```

**Step 4.** Ask what each custom role allows on it.

```bash
get "connectors/$CONNECTOR_ID/rbac_roles"
```

**Step 5.** Delete the `anthropic-beta` line from the wrapper and repeat step 3. The call returns 404 Not Found even though the connector exists, so a 404 from these endpoints is a reason to check the header before doubting the ID. Restore the line afterward.

**Before you share the output,** read through it. Any Connectors API entry that names a member includes the member's user ID, name and email address, so output pasted into a ticket or a log can carry those details.